`/pdf-viewer:sign`, part of Anthropic's PDF Viewer plugin, gives Claude two ways to locate the spot for a signature image. If the PDF contains a signature field, Claude is told to use that field's coordinates. Otherwise it is told to ask the user: "Which page, and where on the page? (e.g., bottom-right of page 3)"